**Q: Someone mentioned the Claude for commerce plugin "has skills." On which subjects, and when do they kick in?**

The Claude Code plugin that ships with the Claude for commerce blueprint carries six skills, one on each of these subjects:

- architecture
- prompt caching
- UI as tools
- trust and safety
- evals
- merchant operations

A skill loads whenever your Claude Code conversation matches it. Discuss rendering product comparisons as UI components, for instance, and a conversation that matches the UI as tools skill brings it in. These six are the plugin's own, distinct from the five skills that the shopping agent uses and the five that the merchant agent uses.